`view`, `create`, and `str_replace` are the values `input.command` takes when Claude performs a file operation with the Claude API's code execution tool. `view` comes with `path`; `create` comes with `path` and `file_text`; `str_replace` comes with `path`, `old_str`, and `new_str`. Each call is a `server_tool_use` block named `text_editor_code_execution`, and a `text_editor_code_execution_tool_result` block follows it.

```json
{
  "type": "server_tool_use",
  "id": "srvtoolu_01D5E6F7G8H9I0J1K2L3M4N5",
  "name": "text_editor_code_execution",
  "input": {
    "command": "create",
    "path": "new_file.txt",
    "file_text": "Hello, World!"
  }
}
```